**Changing part of an existing federation rule**

To change some settings of a workload identity federation rule in the Claude API, send a partial update containing the body parameters you want to set. Put the rule's ID, such as `fdrl_01SDCCSbTxrXDpWc1phhtcfK`, in the URL as `federation_rule_id` and use the POST method. You get a `FederationRule` object back. This operation is named Update Federation Rule, and it needs an `org:admin` OAuth access token.

```
POST /v1/organizations/federation_rules/fdrl_01SDCCSbTxrXDpWc1phhtcfK
```